**Does container reuse cover Skills we uploaded ourselves?**

*We got follow-ups working with Anthropic's Excel Skill. Now we're swapping in our own uploaded Skill, and a colleague claims that keeping the container is only possible with the pre-built ones. True?*

Your colleague is mistaken. Reusing a container, the code execution environment where Agent Skills run, works in the Claude Messages API with Anthropic Skills and custom Skills alike. The `container` object has the same shape for both. Here is a Python SDK continuation for a custom Skill after `pause_turn`, the stop reason for a paused long-running operation:

```python
container={
    "id": response.container.id,
    "skills": [
        {
            "type": "custom",
            "skill_id": "skill_01AbCdEfGhIjKlMnOpQrStUv",
            "version": "latest",
        }
    ],
}
```

Compare it with your multi-turn Excel request, whose entry is `{"type": "anthropic", "skill_id": "xlsx", "version": "latest"}`. Only the `type` and `skill_id` values differ.